**Q: I'm writing a parser for the Claude for Government Analytics API. What's in a `/usage` row?**

In this beta API, a row has `starting_at`, `ending_at`, `group`, and a `usage` object:

```json
"usage": {
  "uncached_input_tokens": 297877,
  "cache_creation": {
    "ephemeral_1h_input_tokens": 0,
    "ephemeral_5m_input_tokens": 458327
  },
  "cache_read_input_tokens": 5718706,
  "output_tokens": 166493,
  "total_tokens": 6641403,
  "server_tool_use": {
    "web_search_requests": 0
  },
  "requests": 124
}
```

`group` shows what the row is split by, such as `product`, `model`, or `actor`, and a field is `null` if you don't group by it. With `group_by[]=actor`, `group.actor` describes the member through `type` (`user_actor`), `user_id`, `name`, `email_address`, and `deleted`. The `cache_creation` object splits prompt cache writes into 1-hour and 5-minute writes.